Threads delta streaming, initial session events and model effort for Managed Agents all became supported in Anthropic's command-line tool on 2026-07-22. They were announced as one API feature entry in the anthropics/anthropic-cli project. That entry belongs to version 1.19.0 of the `ant` CLI, published one day before version 1.20.0.